The `domains` column of Anthropic's zero data retention (ZDR) eligibility list CSV holds a company's domains separated by semicolons, and some companies have none. Next to it, under the same header row, is `legal_name`. A company on Claude Platform compares both with each end customer's primary domain and legal name, skipping personal email domains such as `gmail.com`. The work happens on the company's own systems, using its own tools or the account team's matching script, and no end-customer names go to Anthropic. Record the version ID, date, and result per end customer.